Claude Platform on AWS provides async tools through the Messages API, so an application can answer a slow tool call immediately and send the result when it's ready. Eleven models are supported: Claude Fable 5.2, Claude Fable 5.1, Claude Fable 5, Claude Opus 5.6, Claude Opus 5.5, Claude Opus 5, Claude Opus 4.8, Claude Sonnet 5.6, Claude Sonnet 5.5, Claude Sonnet 5, and Claude Haiku 5.5. The list contains no Claude Mythos model.